After finishing the first setup of his handheld, a freelance illustrator wants to send over one edited file and then see what the device prints. He is unsure how to phrase this so that Claude uses the right instructions.

The cardputer-buddy skill in the cwc-makers plugin lists four jobs for an M5Stack Cardputer-Adv that has already been provisioned with m5-onboard: adding a new app, pushing a single changed `.py` file without re-flashing, watching device serial logs, and running a one-shot REPL command, meaning a single piece of MicroPython executed on the device. Its listed triggers are "add an app", "push to the cardputer", "tail the device", "run on the device", and follow-up work after `/maker-setup`, the plugin's entry command. The illustrator can say "push to the cardputer" for his edited file and "tail the device" for the logs.